An open-source maintainer, Kwame, wants a single check that notices when Claude Code is about to touch files under `src`, and contributors run it on Linux, macOS, and Windows. His first attempt, the pattern `^src/`, matches nothing on any machine.

Two changes fix this `PreToolUse` hook, which Claude Code runs before processing a tool call. For `Write`, `Edit`, and `Read`, `tool_input.file_path` is absolute, so he should match a segment such as `/src/` instead of anchoring with `^`. On Windows the path uses backslashes, so he must normalize separators before comparing. In a Bash script file:

```bash
#!/bin/bash
FILE_PATH=$(jq -r '.tool_input.file_path')
FILE_PATH="${FILE_PATH//\\//}"
if [[ "$FILE_PATH" == */src/* ]]; then
  echo "$FILE_PATH" >> src-edits.log
fi
```

A hook written in Python does the same conversion with `file_path.replace("\\", "/")`.